**Q:** I just switched Claude Code to `auto` mode with Bash sandboxing on. If a command needs a site that I never added to my allowed list, who decides whether it gets through?

**A:** In the `auto` permission mode, Claude can name the host in the command's `allowed_domains` parameter. The classifier, which reviews commands in auto mode, then reviews that host together with the command. Hosts that Claude didn't name can be blocked.

The classifier also decides on unsandboxed commands that need approval, such as when Claude asks to run a command outside the sandbox after a failure. The exception is the set of actions that no mode auto-approves. A denied domain, the `strictAllowlist` setting, or the managed `allowManagedDomainsOnly` setting can refuse a host before auto mode sees it.